When Claude wants to answer a comment on a design or deck in Claude Desktop on third-party (3P), only one kind of session makes it ask the user first: a Code session. Chats, tasks, and scheduled runs in the Claude tab allow the reply with no prompt. Closing out feedback needs no approval either, so a user may find that Claude has marked as resolved a comment thread that it could see, with no question beforehand.